**I've been building a Claude Managed Agents agent for a while and we're getting close to shipping it. I was planning to sit down with Anthropic's security guide and go through it line by line next to our config. Is that the only way to do this?**

No, Claude Code has a command for that stage. Before the agent goes to production, run:

```
/claude-api managed-agents-secure
```

It gives you the security check in one command, in place of reading Anthropic's published security guide line by line against your agent's configuration. The command makes that comparison between the agent's settings and the guide, and its report lists the settings to change. Since you are close to shipping, you are at the point that Anthropic's changelog names for running it.